**Connecting to Claude on Microsoft Foundry from PHP**

When a PHP application gets its Claude access through Microsoft Foundry, the Anthropic PHP SDK has a platform-specific class for the job. Import it, then build the client by calling the static `::withCredentials()` method on it:

```php
use Anthropic\Foundry\Client;
```

The namespace carries the short platform name, Foundry, which makes the fully qualified class name `Anthropic\Foundry\Client`.